Ten minutes before a customer demo of a garden-design assistant, the presenter switches to a borrowed laptop. She wants to know whether the machine can obtain a Google token without launching the whole app.

The assistant calls Claude Models on Google Cloud (Anthropic managed), whose requests carry a Google OAuth 2.0 access token. Unless the code passes its own token provider or credentials object, the SDK client takes that token from Application Default Credentials (ADC). One gcloud command checks that ADC is working:

```bash
gcloud auth application-default print-access-token
```

The command prints an access token. If ADC isn't set up on the laptop yet, `gcloud auth application-default login` is the route for local development. The check covers credentials only. Google Cloud also verifies the caller's IAM permission on every request and returns HTTP 403 when it's missing.